**New admin here. Someone is leaving the team on Friday, and I planned to use the sign-out API so they can't get back into Claude. Is that enough?**

It isn't. A member signed out with the Claude API's Sign Out User endpoint (`POST /v1/organizations/users/{user_id}/sign_out`, in beta for Claude Enterprise organizations) keeps their role and can sign in again right away. The call ends their current sign-in sessions but doesn't lock them out.

Two steps do keep a person out. You can remove them from the organization, or, if your organization uses single sign-on, you can block them in your identity provider. Signing out also leaves API keys and the member's Claude Code cloud sessions and routines untouched.